`put-trusted-access-program-account-enrollment` controls which programs an AWS account is enrolled in: `--program-identifier` picks the program and `--opt-in` sets its state. An Enterprise Frontier Safeguards (EFS) platform on Amazon Bedrock first disables EFS and Enterprise Data Controls, so that an enrollment by its AWS Organization isn't inherited, and then enables the platform program. The two opt-outs could end the account's zero data retention as well.

```bash
aws bedrock put-trusted-access-program-account-enrollment \
  --program-identifier anthropic-efs \
  --opt-in disabled \
  --region us-east-1

aws bedrock put-trusted-access-program-account-enrollment \
  --program-identifier anthropic-edc \
  --opt-in disabled \
  --region us-east-1

aws bedrock put-trusted-access-program-account-enrollment \
  --program-identifier anthropic-efs-platform \
  --opt-in enabled \
  --region us-east-1
```